A team may commit to answering Data Subject Access Requests (DSARs) sooner than the law demands. When such an internal SLA (service-level agreement) is tighter than the legal deadline and is recorded under `## DSAR process` in `~/.claude/plugins/config/claude-for-legal/privacy-legal/CLAUDE.md`, it becomes the working deadline, with the legal backstop noted alongside it. The dsar-response skill of Anthropic's claude-for-legal privacy-legal plugin applies this rule.